The gateway's key is what a self-hosted Claude Managed Agents server asks for on its egress gateway listener. The egress gateway is an optional proxy placed between your sandboxes and the internet, and the listener is off until you turn it on. Its default address is port 8410 on every interface. Traffic there is plain HTTP, and the answers include stored credential values, so the gateway should be the only thing able to reach the port. The Compose stack and the server Helm chart restrict it that way. With any other method of running the server, you set up the restriction yourself.